A ski resort's developer is moving a snow-report agent's tool execution onto a server in the lodge. His deployment system injects settings as environment variables, while his laptop tests are typed by hand, and he wants to know what the process needs in both cases to find its jobs and be allowed to take them.

A self-hosted worker for Claude Managed Agents (beta, header `managed-agents-2026-04-01`) needs two values. The environment ID selects the queue it serves, and the environment key authenticates it to that queue. The `ant` CLI accepts them as flags:

```bash
ant beta:worker poll \
  --environment-id "<environment-id>" \
  --environment-key "<environment-key>"
```

It also reads them from variables set on the worker host:

```bash
export ANTHROPIC_ENVIRONMENT_ID="<environment-id>"
export ANTHROPIC_ENVIRONMENT_KEY="<environment-key>"
ant beta:worker poll
```

Flags suit the laptop tests, and the variables suit the lodge server's deployment system.